A training coordinator receives a draft report whose conclusion is that one machinist read a drawing wrongly. She doubts the inquiry went far enough. The root-cause-capa skill in Anthropic's Claude for Manufacturing plugin addresses failures that cluster by operator, and tells Claude to name the pattern, not the person's competence. It contrasts two readings. "The operator misread the print" is a symptom. "Two revisions of the print were in circulation and the shop copy was not controlled" is a root cause, and it is the same evidence read properly. In the skill's clustering table, grouping by operator points at training or a work-instruction gap and is marked to be handled with care. The skill holds that an investigation terminating on a named individual has almost always stopped one question early.